**Writing my own stop rule for an eval loop on a Claude app. My draft says "stop the first time the gain is tiny." Reasonable?**

That rule stops too early. The `/claude-api hillclimb` workflow, which repeats a change-and-rerun cycle against a fixed eval, calls a plateau only when the target metric improves by less than a threshold, delta, for K consecutive rounds, with K >= 3. Even two flat rounds are too few.

"Tiny" also needs a definition. Delta has to sit above the noise floor, meaning the run-to-run variation you measured for the eval before the loop began. If delta is finer than the eval can resolve, the rule never fires honestly. Measure the noise first, set delta above it, and require at least three rounds in a row below delta.